"Wide shot, full body in frame, environment dominant" describes an opening frame as though it were a still image, and so does "Vertical 9:16 selfie POV — face fills the upper two-thirds of the frame". Two more phrasings of the same kind are "Over-the-shoulder, with the laptop screen visible in foreground" and "Medium shot framing chest-up". All four are models for how to set a Seedance 2.0 reference-to-video segment's starting framing, offered by the QuickDesign skill in `first-frame-not-camera-motion.md` within anthropics/claude-plugins-community.